The founder of a small hedge fund is comparing portfolio analytics tools that work with Claude. Her comparison sheet has two blank columns: whether the vendor uses customer data to train models, and what certification the vendor reports.

For Omega Point, the investment intelligence platform whose connector lets Claude reason over a user's portfolio, both answers appear in its Claude marketplace listing. On training, the company states: "Omega Point never trains models on your data." On certification, it states that it is "SOC 2 Type II certified." Both are Omega Point's own statements about Omega Point, so she records them in her sheet as vendor claims. The listing adds a related point on access: users authenticate with their own credentials and see only the data they are entitled to.